**Q: For our agent's MCP servers, the plan is one tool per API endpoint so that everything is covered. Is that how Anthropic's engineers do it?**

No. Anthropic's forward deployed engineering (FDE) team designs tools around the agent's tasks rather than mirroring every API endpoint. MCP servers are what connect the agent to a company's systems, and the team's method for designing them starts from the workflow. List the reads and writes that each step needs, then group them into servers, usually one per source system, and shape the tools to fit what the agent has to do. The team's playbook points to "Writing effective tools for agents" for more depth on tool design.